"Fewer tabs, less copy-paste. Better software, faster." The line sums up a claim about engineers staying in flow as they move between planning, writing code and managing issues. It refers to Claude Code pulling in issue details and project status using structured, real-time context from Linear, delivered through Linear's MCP integration, which links the two products. The speaker was Linear's Head of Engineering, Tom Moor, quoted by Anthropic when it announced remote MCP support on June 18, 2025.